**Q: Where am I supposed to put `autoModeRules`? Some of our Claude Desktop on 3P machines pick up my rules and others act as if they don't exist.**

Set `autoModeRules`, the key that gives the Auto mode safety classifier your block and allow rules, in the place where your devices get their configuration.

The machines that ignore your rules may be on the Enterprise Admin Console's configuration. A device on that configuration ignores `autoModeRules` from the other sources. For those devices, set the key in the admin console. In a mixed fleet, find out which configuration each group of devices uses, then set the key there.